**Q: I stored the access token from a customer's Linked billing connection yesterday, planning to keep using it. Was that a mistake?**

That token has expired by now. In the Linked billing beta on the Claude API, each connection (the link between your OAuth app and one customer's Claude organization) gives you an access token that expires within 1 hour. It is also limited in reach: it can bill only the customer whose connection produced it, never another one.

To keep billing with customers' own tokens over time, use a refresh token. A refresh token gets new access tokens without asking the customer again. Your app receives one when **Offline access** is turned on and you request the `offline_access` scope as the customer approves.